Two results or twenty, the usage fee is identical: each search that Claude performs is recorded as a single use. What carries forward is the retrieved material. If Claude searches a second time before finishing its turn, the results so far are input tokens for that continued work. When the user sends a follow-up message, the results count as input tokens in that later turn too. Both rules belong to the web search tool on the Claude API.